A Content Credential is signed provenance metadata, following the Coalition for Content Provenance and Authenticity (C2PA) open standard, that Claude attaches when it generates a supported file type such as a PNG or JPEG. Because it is metadata attached to the file, it can be stripped. Format conversion, re-saving, screenshots, and other means can remove it, and the resulting file may then carry no detectable Claude mark even though Claude generated the original.